**Clearing stale memories ahead of the limit**

Outdated and duplicate entries use up room in a Claude Managed Agents memory store (beta), where writes to new memories fail once 10,000 are stored. Pruning them early avoids that failure. Python code drops an unneeded memory `mem` from `store` like this:

```python
client.beta.memory_stores.memories.delete(
    mem.id,
    memory_store_id=store.id,
)
```

The same removal is available from the CLI as `ant beta:memory-stores:memories delete` and over HTTP as `DELETE /v1/memory_stores/{memory_store_id}/memories/{memory_id}`.